An `inference_geo` value supplied in a session's `model` override is applied by Claude Managed Agents, so that session runs in the named inference geo. The override travels in `agent_with_overrides`, the form of the `agent` parameter that adjusts an agent for one session. At session creation the value is validated against the workspace's `allowed_inference_geos`. In this Python example, `geo` holds one of the workspace's allowed values:

```python
session = client.beta.sessions.create(
    agent={
        "type": "agent_with_overrides",
        "id": agent.id,
        "model": {"id": "claude-opus-5-6", "inference_geo": geo},
    },
    environment_id=environment_id,
)
```

Because the object replaces the agent's `model` in full, the agent's own `effort` is not carried over.